**`--renew-before=720h` on the tunnel's renewal command**

The `--renew-before=720h` flag belongs to the `renew-cert` command of the setup component in a Docker Compose deployment of a Claude Enterprise MCP tunnel. With it, the proxy's server certificate, which lasts 90 days, is renewed once 30 days or less remain.

```bash
cd /path/to/mcp-tunnel && docker compose run --rm -T setup renew-cert --output=dir:/data --renew-before=720h
```

Replace `/path/to/mcp-tunnel` with the deployment directory's path and run the command once as a test. Because a new install's certificate isn't due yet, the log shows `server certificate not yet due for renewal; skipping`.